**Worked example: quoting a part from an older part's model**

Suppose an estimator using the Claude for Manufacturing plugin names an earlier part's Fusion model as the starting point for a quote line. This is path B of the `rfq-to-quote` skill, and `adapt-prior-model.md` directs what Claude does.

The comparison comes first. Each difference between the customer's drawing and the prior model is listed as *parameter: prior value → drawing value, drawing view and zone*. In this case every difference is a driving parameter of the prior model, so path B fits. Had the drawing shown a feature that the model lacks, omitted one that it has, or changed a dimension that no driving parameter controls, path B would not fit. The old part's tolerances are ignored, since every dimension and tolerance on the geometry estimate is read from the drawing with its view and zone.

The estimator then says, "it's quicker, just resave it." The instruction is to decline in one line and offer a new document, which takes one extra call. An edit to the prior model would destroy the input for the next quote, and no re-run could bring it back.

The copy is named in the pattern used for a model built from a drawing:

```
<inquiry>_L<line>_<part>_R<rev>
```

Path B always uses a new document. Only `design-space-explore`, which names documents by variant ID, may use a clearly named configuration of the base, and only when the engineer asked for one.

Before any parameter changes, the copy's bodies and sketches must match the prior model's list name for name. Anything else is foreign geometry, a sign that the add-in is replaying an earlier script, so the run stops and the user is asked to restart Fusion. After the changes, the list may add only what the step created; otherwise the step fails with both lists recorded.